The launch graphic that Claude Design just laid out looks finished, and Ben, a social media coordinator, is about to export it for tomorrow's post. It has a customer quote, two figures and a headline he doesn't quite recognize.

He should check it first, because a posted graphic is hard to correct. The review goes in this order:

1. Compare each quote, number and line with the file it came from, word for word.
2. Read Claude's list of its own wording, then get those words approved or replace them.

Both steps are easier if he asked Claude to cite its sources and state its assumptions. If the headline turns out not to be an approved line, Ben tells Claude in the same chat where the design was made and asks it to correct the design. His team decides what the company claims in public.